# Briefing for Sales Teams: Where compose-outreach Waits for the Seller

**Subject.** This briefing covers the compose-outreach skill in the partner-built Common Room plugin, published in Anthropic's knowledge-work-plugins repository.

**Shape of the process.** Six of the skill's seven steps send nothing: looking up the target, searching the web for hooks when Common Room's signals are thin, reading Spark when available, identifying the best hooks, generating the three message formats and annotating the choices. The seventh, enrollment in a sequence, happens only when the seller wants to send.

**The reasoning is shown.** The drafts end with 2–4 sentences of signal notes that state the signals used and why, any assumptions and alternative angles. Claude is instructed to offer enrollment at that point and never to enroll without being asked.

**The drafted email may not be what goes out.** For a sequence without RoomieAI prompts, the existing sequence content is sent, and Claude is told to say so. For a sequence with them, Claude fetches drafts through commonroom_get_message_drafts (up to 10 contacts per call) and suggests edits that bring in the hook while preserving the admin's prompt and voice. Those snippets occupy RoomieAI slots inside the sequence's template and do not replace the whole email. Sellers should note that edits persist on the contact and carry into later enrollments.

**Failures need a decision.** After enrolling, Claude reads commonroom_list_action_logs with the runId and gives a per-contact result of succeeded, pending or failed, with a reason for each failure. The skill rules out automatic retries because a repeat opens a new run and can enroll the same contacts twice. A rerun is limited to the failed contacts and requires the seller's agreement.